**Choosing which organization gets a bucket**

A company with several Claude Platform organizations should settle which one a storage bucket belongs to before any workspace starts using it. That first use binds the bucket to the workspace's organization, and planning should assume the binding will never be undone. This rule applies to the customer-owned bucket you select in the Claude Console when turning on Enterprise Frontier Safeguards (EFS), which is in beta.